When protected health information (PHI) shows up in a public Slack channel, in a private channel Claude was invited to, or in any channel with Claude turned on, a healthcare organization starts by notifying its HIPAA privacy officer and running its incident process. Next, the message is deleted in Slack. That deletion is not the end of the cleanup, since Anthropic's transcripts of Claude Tag conversations keep a message they already include. Claude Tag is the Claude app for Slack channels in a workspace connected to the Claude organization.